Months after his documentation change for the Anthropic Terraform provider was submitted, a technical writer named Owen learns that his employer holds rights to what he writes, and that he never had its permission to contribute. He asks whether he must say anything.

He must. In section 8, "Notification," of the Individual Contributor License Agreement v2.2 (`CLA.md` in `anthropics/terraform-provider-anthropic`), a contributor agrees to notify Anthropic, PBC of any facts or circumstances they become aware of "that would make these representations inaccurate in any respect."

The representations are the statements a contributor makes in the agreement. One says that, where an employer has such rights, the contributor has received permission to contribute on its behalf, the employer has waived the rights, or it has executed a separate Corporate CLA (Contributor License Agreement) with Anthropic. If none of these is true for Owen, he tells Anthropic, PBC what he has learned.